# Field notes from a first batch run

These notes follow one turn of programmatic tool calling on the Claude API, using the Python SDK, `claude-opus-5-6` and the code execution tool `code_execution_20260120` (the earliest version that supports the feature). In this feature, code written by Claude runs in a container and calls tools that the client executes.

**The script.** Asked for the best-performing sales region, Claude can produce a loop like this:

```python
regions = ["West", "East", "Central", "North", "South"]
results = {}
for region in regions:
    rows = json.loads(await query_database({"sql": f"<sql for {region}>"}))
    results[region] = sum(row["revenue"] for row in rows)

top_region = max(results.items(), key=lambda item: item[1])
print(f"Top region: {top_region[0]} with ${top_region[1]:,} in revenue")
```

`query_database` is the client's tool. The code awaits it as a function, hands it a dict of inputs, and decodes the returned JSON string with `json.loads`. Only the winning region and its revenue get printed.

**First pause.** The response includes a `container` object. Its ID has to go back on the next request, for example `container="container_xyz789"` in `client.messages.create`. Without it, the API refuses a request that has programmatic calls pending.

**Building the reply.** `messages` repeats everything so far. It opens with the user's question, continues with the assistant turn as received (`text`, the `server_tool_use` block named `code_execution`, and `tool_use` blocks with their `caller` `type` and `tool_id`), and ends with a user message holding the result.

**After the reply.** Execution continues from the point where it stopped. The next response may bring further programmatic `tool_use` blocks, or it may complete the run so that Claude continues the turn. The client needs a loop, since one reply is not always enough.

**Timing.** A pending call times out after about 4 minutes with a `TimeoutError` inside the code.